"AI Fluency for creative work" on Claude Academy builds on another course, "AI Fluency: Framework & Foundations", and adapts it to the creative context. In that context authorship, distinctiveness, and the relationship with an audience raise unique considerations for collaborating with AI. The creative course treats the foundational concepts only lightly, so participants who want a deeper understanding should finish "AI Fluency: Framework & Foundations" before they begin.